**Noun first, verb second: word order in Claude API shell commands**

To act on something in the Claude API from a shell, name the thing first and the operation after it. Listing models is `models list`, and a resource nested inside another is joined to its parent with a colon. This ordering is the `ant` CLI's syntax, written `ant <resource>[:<subresource>] <action> [flags]`. A forgotten resource name can be looked up with the first command below, and a forgotten flag with the second.

```bash
ant --help
ant models list --help
```